# Help desk questions about Claude Desktop update restarts

**Can Claude Desktop restart during my presentation?**
It can when an administrator has set `autoUpdaterIdleRestartHours`, which limits how long a Claude window in front holds back a downloaded update on an idle device. Ten minutes without input counts as idle, even while someone reads or presents. A notification appears a minute before the restart, and input, device tasks and unsaved work all postpone it.

**Will a forced update interrupt a running task?**
The forced restart governed by `autoUpdaterEnforcementHours` waits while Claude is mid-task on the device, whether the key is set or not. It also waits when the update server doesn't answer. Updates usually install before that deadline, after 10 minutes with no window in use and no task running.

**Why was Claude closed this morning?**
On macOS outside third-party deployments, Claude closes instead of restarting if the keychain is locked and the device is locked or idle. That holds for forced auto-updates and for restarts under `installedUpdateEnforcementEnabled`, which applies a version installed while auto-updates are blocked. With that key on Windows, Claude may not reopen, and other signed-in users' tasks may end. If Claude stays closed that way, scheduled tasks and background work stop until a user opens it.

**Why is our server-delivered value ignored?**
An MDM (device management) profile made up only of app-behavior keys causes the app to disregard user or server values that could undo `disableAutoUpdates`, `installedUpdateEnforcementHours`, `autoUpdaterEnforcementHours` or `autoUpdaterIdleRestartHours`. Move any such values into the MDM profile.